Imagine batching a request that asks `claude-opus-5-6` to summarize a meeting, with a limit of 1024 tokens. In the Anthropic C# SDK's Message Batches API, the model, the limit and the conversation sit together in one nested object, while a string that names the request sits beside it. The nested object is `Params`, and the naming string is `CustomID`.

```csharp
new()
{
    CustomID = "meeting-summary",
    Params = new()
    {
        Model = "claude-opus-5-6",
        MaxTokens = 1024,
        Messages = [new UserMessageParam { Content = "Summarize this meeting: ..." }],
    },
},
```